**Q: One of our analysts has no Claude button in the Excel ribbon. She's in a subgroup of the group we assigned the add-in to, so she should be covered, right?**

She isn't covered that way, because nested groups aren't supported for this assignment. When the Claude Office add-in is missing from someone's ribbon, the debug command in Anthropic's claude-for-msft-365-install plugin says to check assignment. Open M365 Admin Center → Integrated apps → your add-in → Users tab, and see whether the user, or the group she belongs to, is assigned there. Membership in a subgroup of an assigned group does not count.